A pytest suite already pushes sample invoices through a bakery chain's Claude-powered invoice extractor and scores the fields. Its maintainer wants a browsable report of results and assumes the suite must be thrown out for a new scaffold.

It stays. In the `/claude-api build-eval` workflow for Claude apps, an existing harness (the script that runs the app over inputs) is not replaced. It gets a thin adapter that emits two outputs in the shape the report expects:

```
results.jsonl
traces/
```

That shape is the only contract the eval report needs, so the code that produces it can remain whatever the team already runs. The same rule covers the grader, the function that scores each output: the field-scoring code is wrapped, not rewritten. The maintainer adds only the adapter and any piece that is missing.